Dmitri's automation ran a review that was meant to comment on a pull request, but the PR shows nothing new. He needs to work out where it went wrong.

He ran Claude Code's ultrareview (a research preview) with posting enabled, which needs v2.1.227 or later and a `github.com` pull request:

```bash
claude ultrareview 1234 --post
```

Normally the subcommand prints the findings, starts the post right afterward, and writes the link to stderr. Two situations leave the PR without a comment. If the run fails, is stopped, or times out, nothing is posted. If the review completes but the comment isn't posted, Claude Code prints the reason to stderr while the findings remain on stdout. Dmitri should read his stderr log first, and if the review did complete, he can post the stdout findings by hand.